**What URL do I call to read or change data controls for a Google-managed project in the Claude API?**

Both operations use one path in the Claude API's beta Data Controls endpoints for Google-managed projects: `/v1/organizations/providers/google/projects/{project_number}/data_controls`. The HTTP method decides what happens. A GET request reads the Google Cloud project's data controls, and a POST request updates them.

```
GET  /v1/organizations/providers/google/projects/{project_number}/data_controls
POST /v1/organizations/providers/google/projects/{project_number}/data_controls
```

The first is named Get Google-Managed Project Data Controls, and the second is named Update Google-Managed Project Data Controls. In both, `{project_number}` is the path parameter for the Google Cloud project whose controls you want. The data controls in question are the project's encryption keys and storage buckets for Claude on Google Cloud's Agent Platform.